**We run an agency with several campaigns going at once. How does Higgsfield AI handle shared work, and can we tell who or what is consuming the budget?**

Higgsfield AI organizes team work in shared projects, with clear roles and pooled credits, according to its Claude Marketplace listing. For budget visibility, the platform tracks credit usage along three lines: by project, by model, and by team member. The stated purpose is to let teams see where their budget goes. An agency could therefore check how many credits went to a given project, to a particular generative model, or to one person on the team.